A senior lawyer scanning a review grid doubts one answer about a supplier agreement and wants the contract language behind it without opening the agreement first. The workbook from the tabular-review skill, in Anthropic's corporate-legal plugin (repository anthropics/claude-for-legal), keeps that evidence in two places on its `Review` sheet, as its Excel Output Spec requires.

After every data column there is a hidden `_source` column whose cells take this form:

```
[quote] | [location]
```

Each data cell also carries a cell comment containing the same quote and location. The comment exists so that the evidence surfaces on hover even while `_source` stays hidden. The lawyer can hover over the doubtful cell and read the quoted passage along with where in the document it appears.